**Telling Claude what a tool argument expects**

A parameter named `old_str` with the type `str` says little about what value belongs there. A sentence attached to the parameter helps Claude understand it, for example that the text has to match exactly. When a Model Context Protocol (MCP) tool is written with the MCP Python SDK, that sentence goes in the function signature through Pydantic's `Field` class:

```python
from pydantic import Field

def edit_document(
    doc_id: str = Field(description="Id of the document that will be edited"),
    old_str: str = Field(description="The text to replace. Must match exactly, including whitespace."),
    new_str: str = Field(description="The new text to insert in place of the old text.")
):
    ...
```

Each argument carries its own description.